**EFS eligibility by offering type**

Eligibility for Enterprise Frontier Safeguards (EFS) applies to different people depending on the offering. For a promptable offering it is a gate on everyone: you can serve EFS only to end customers (your own customers) who are eligible when you first serve them. For a non-promptable offering on Claude Platform it applies narrowly. You can serve all of that offering's end customers, and just the ones who store their own safety data and review their own Safety Cases have to be eligible.